# Decision guide: which Claude Code binary belongs in a self-hosted runner image

Runners execute cloud sessions for Claude Code self-hosted environments, which are in public beta on Team and Enterprise plans. The image downloads the binary from `https://downloads.claude.ai/claude-code-releases/${CLAUDE_CODE_VERSION}/linux-x64/claude`, which leaves three choices.

## Minimum version

| The runner will | Claude Code version |
|---|---|
| Run sessions at all | v2.1.224 or later |
| Serve Claude Tag sessions | v2.1.229 or later |
| Clone Bitbucket Cloud repositories over SSH | v2.1.335 or later |
| Work with a self-hosted Agent Proxy | v2.1.352 or later |

For the Agent Proxy's egress check script, also install `iputils-ping`.

Bitbucket Cloud takes configuration beyond the update. Replace any `--git-ssh-rewrite bitbucket.org` with `--git-ssh-rewrite ssh.bitbucket.org`, allow port 22 egress to that host, and add its host key to `known_hosts`. Settings in an existing `Host bitbucket.org` SSH config block, apart from `HostName bitbucket.org`, get copied to a `Host ssh.bitbucket.org` block. Runners already passing `ssh.bitbucket.org` or `altssh.bitbucket.org` without `bitbucket.org` just update and leave the flag alone.

## Source of the version number

- **Follow stable** with the command below. Running it again after a new stable release rebuilds the download layer with that binary.
- **Pin** a release for reproducible builds by setting `CLAUDE_CODE_VERSION` to its version number.
- **Go ahead of stable**, for instance when a newly launched model requires a newer release, by writing `latest` where the URL says `stable`.

```bash
docker build \
  --build-arg CLAUDE_CODE_VERSION="$(curl -fsSL https://downloads.claude.ai/claude-code-releases/stable)" \
  -t <your-registry>/claude-runner:latest .
```

## Platform

ARM nodes take `linux-arm64` in place of `linux-x64`. Musl-based images such as Alpine take `linux-x64-musl` or `linux-arm64-musl` and need extra packages. Since the URL is Claude Code's standard release location, the download can be checked against the release's signed manifest.